**Can I get Claude Sonnet 5.6 to use one particular tool when it won't accept a forced call?**

Yes, by asking for it, though the call isn't guaranteed. Claude Sonnet 5.6 returns a 400 error for the Messages API `tool_choice` types `tool` and `any`, so keep `tool_choice` at `auto` and name the tool in a `user` message:

```json
{"role": "user", "content": "What's the weather like in London? Use the get_weather tool in your response."}
```

Under `auto`, Claude might still answer directly and leave `get_weather` uncalled. Your code should look through the response's `content` for a `tool_use` block, the block that carries a tool call's name and input, before assuming that the call happened. This approach also works on other models, since all Claude models support `auto`.